While reviewing a colleague's pull request, Rafael sees that the reply to a removal call holds the same identifier twice under different names. The colleague picked the shorter name, and Rafael wonders whether the two could ever differ and which one new code should read.

The reply is the `BetaDeletedOrganizationWebhookEndpoint` object that the Claude API returns from Delete Organization Webhook Endpoint, the beta method `DELETE /v1/organizations/webhooks/{webhook_endpoint_id}`. It has both `id` and `webhook_endpoint_id`, and each holds the ID of the deleted webhook endpoint. The `id` field is deprecated. Code should use `webhook_endpoint_id` instead, and nothing is lost by switching, because `id` always has the same value.

Rafael asks for the field name to be changed. The request itself still needs the header `anthropic-beta: webhooks-2026-10-07`, without which it returns `404`.